One organization can be written several ways, so names are normalized before comparison. "National Aeronautics and Space Administration", for instance, is reduced to "nasa" by lowercasing and by looking up known surface-form variants in `data/alias_map.json`. After this step, called canonicalization, an extracted entity earns a true positive only if it matches a gold (hand-labeled) entity from that same document. This is the entity-matching rule of the knowledge graph evaluation in Anthropic's claude-cookbooks repository.